**Q: To let a second team in, I added a `claims` entry beside the existing `subject_prefix` on our Claude federation rule. Now the first team is locked out too. How did adding access remove it?**

You added a requirement. The matchers in a Workload Identity Federation rule's `match` block combine as a logical AND, so Anthropic accepts a JWT only when it satisfies every populated matcher. The first team's tokens meet `subject_prefix` but not the new `claims` entry.

For either-or logic, a Common Expression Language (CEL) `condition` can list alternatives, such as `claims.team in ["search", "ads"]`. Any other populated matcher still has to pass. Write conditions narrowly, because they are security boundaries. Clearing the block isn't an option: Anthropic rejects a `match` block with no matchers.